**Can someone explain the overall flow for getting a file in front of Claude from Ruby? I keep looking for a single "send file and ask" method.**

It takes two calls. The Claude Files API in the Anthropic Ruby SDK works by uploading first and referencing second. `client.files.upload` sends the file and returns an object with an `id`. That `id` then goes into a content block of a `client.messages.create` request under the key `file_id`.

```ruby
require "pathname"

file = client.files.upload(
  file: Anthropic::FilePart.new(Pathname("manual.pdf"), content_type: "application/pdf")
)

client.messages.create(
  model: :"claude-opus-5-6",
  max_tokens: 16000,
  messages: [{
    role: "user",
    content: [
      { type: "document", source: { type: "file", file_id: file.id } },
      { type: "text", text: "List the setup steps." }
    ]
  }]
)
```

The Files API is out of beta, so no beta header is involved. Calling `client.files` this way needs SDK 1.64.0 or later.